**Claude Sonnet 5: single-turn and multi-turn coding agents**

Claude Sonnet 5 does not necessarily behave the same way in every kind of coding product. Two designs are worth distinguishing. An autonomous, asynchronous coding agent has a single user turn: the developer states the task once and the agent works on it. An interactive, synchronous coding agent has multiple user turns, with a person responding as the work proceeds. Both the token usage and the behavior of Claude Sonnet 5 can differ between these two designs.